**Q: I'm upgrading our MCP client so it handles tools that return arrays. Half the servers we connect to haven't been touched in ages, though. Will my new client stop working with them?**

It will keep working. The compatibility matrix in SEP-2106, the Model Context Protocol (MCP) proposal created on 2026-01-06 that aligns tool schemas with JSON Schema 2020-12, lists a new (post-SEP) client as fully compatible with new servers and with old (pre-SEP) servers. Older servers declare object-only schemas for `inputSchema` and `outputSchema`, and those schemas remain valid under the looser rules.

The pairing of an old client with an old server is listed as unchanged. The only combination with a caveat is an old client talking to a new server, which is compatible only when that server returns `structuredContent` as an object.